`after_id` is an optional string query parameter of the Claude API's List Workspace Members endpoint. Its value is the ID of an object that serves as a pagination cursor, a marker of position in the list. When `after_id` is provided, the endpoint returns the page of results that comes immediately after that object:

```
GET /v1/organizations/workspaces/{workspace_id}/members?after_id={last_id}
```

Here `{last_id}` stands for the `last_id` value of the response already received.